**How users got started with the Claude.ai analysis tool in October 2024**

These steps describe the analysis tool, Claude.ai's built-in feature for writing and running JavaScript code, as Anthropic launched it on October 24, 2024. Anthropic said on November 5, 2025 that the tool was being replaced by code execution capabilities, so the steps are a record of the launch period.

1. **Log into Claude.ai.** The tool was released as a feature preview and was open to all Claude.ai users. Logging in was how a user could turn the preview on.
2. **Find the feature previews.** A user clicked on their name in the bottom left corner to manage all feature previews.
3. **Upload data.** An engineer, in one of Anthropic's examples, could upload performance logs from various servers. A finance team, in another, could upload its monthly financial data.
4. **Review the result.** For the server logs, Anthropic said Claude would identify areas for better resource utilization. For the monthly figures, it said Claude would create a financial dashboard that conveys key trends and informs decision making.

Anthropic's stated reason for using the tool was accuracy. The company said that being able to process information and run code produced more accurate answers, and that this built on the coding and data skills of Claude 3.5 Sonnet, which it described at the time as state-of-the-art.